**Q: Writing an internal comparison of models and I want to cite Anthropic's own safety findings on Claude Sonnet 5.5. Link? I searched platform.claude.com with no luck.**

The document you want lives on anthropic.com, which is why searching the platform site didn't turn it up. It is the Claude Sonnet 5.5 system card, the document in which Anthropic reports its safety evaluations of the model:

https://www.anthropic.com/document/claude-sonnet-5-5-system-card

That card is about Claude Sonnet 5.5 (`claude-sonnet-5-5`, released September 28, 2026), so cite it for that version only. Claude Sonnet 5.6, the current Sonnet model, is a different version, and your comparison should keep the two apart.